**Q: Our latest plugin release has a bug. Can I roll members back to the previous version with the Claude API, and are there side effects?**

You can, and there is one lasting side effect. The beta Update Plugin endpoint changes which stored version of an organization-owned Plugin is served to members, and rolling back to an earlier version is one use for it:

```
POST /v1/organizations/plugins/{plugin_id}
```

Making this change pins the served version. After that, later uploads through the API are still stored, but they no longer change what members are served. Pinning cannot currently be undone, either through the API or in claude.ai. Your eventual fix will not go live for members merely by being uploaded through the API.